**Warming up from the core import path**

Farah's kiosk app for a museum imports everything from the agent library's core path. She wants to warm things up before a visitor asks a question, but her editor can't find the warm-up function on that path, and she doesn't want to restructure her imports.

Version 0.3.314 of the Claude Agent SDK for TypeScript added `prewarm()` to the `@anthropic-ai/claude-agent-sdk/core` entry point. On that version or later she can import it there:

```ts
import { prewarm } from "@anthropic-ai/claude-agent-sdk/core";
```

The function was added as alpha. Two later releases affect how it handles options. Version 0.3.327 made `prewarm()` refuse options that can't be sent to Claude Code, such as an agent with a circular or BigInt field. Version 0.3.349 made it copy the options that a session is sent, so later changes to those objects are not sent.